**Is output the expensive part of a legal summary?**

*Output tokens cost five times what input tokens do, so I figured shorter summaries were where the money is. True for long contracts?*

Not in Anthropic's estimate for 1,000 sublease agreements of 300,000 characters each, where input dominates. Both models read 108,000 input tokens per agreement and write far fewer.

| Estimate | Claude Opus 5.5 | Claude Haiku 5.5 |
| --- | --- | --- |
| Input tokens per agreement | 108,000 | 108,000 |
| Output tokens per summary, including thinking | 6,200 | 3,100 |
| Input cost | $432.00 USD | $54.00 USD |
| Output cost | $124.00 USD | $7.75 USD |
| Total | $556.00 USD | $61.75 USD |

The Haiku column uses its long-prompt prices, which apply to prompts over 100,000 tokens. Output counts include thinking and vary by document and by run.